`agent`, `environment_id` and `async_tools` are the fields passed in a minimal `client.beta.sessions.create` call for Claude Managed Agents in TypeScript. The first references an existing agent by ID and version, the second names the environment, and the third is set to `{ type: "enabled" }`. Awaiting the call yields an object with the session's `id` and `status`.

```typescript
const session = await client.beta.sessions.create({
  agent: { type: "agent", id: agent.id, version: agent.version },
  environment_id: environment.id,
  async_tools: { type: "enabled" },
});
console.log(session.id, session.status);
```